**When I optimize over permutations I always start with the identity, since the most symmetric setup feels like it should win. Am I right to trust that?**

Not reliably, according to the "spread vs cluster" pattern in the math-olympiad skill, which belongs to the math-olympiad plugin in the GitHub repository anthropics/claude-plugins-official. For optimization problems over permutations or configurations, the pattern holds that the symmetric choice, meaning the identity, the diagonal or regular spacing, is often the worst case and not the best. The skill also states when the intuition "symmetric = optimal" breaks down: it fails when the objective rewards large substructures that symmetry prevents. The claim is "often", not always, so the thing to check is whether your objective depends on such large substructures.